# Questions and answers: Okta with the Claude apps gateway

The Claude apps gateway signs Claude Code users in through an OpenID Connect (OIDC) identity provider. With Okta, the setup depends on which kind of authorization server `oidc.issuer` names in `gateway.yaml`.

**How do the two kinds of issuer look?**
An org authorization server has a URL such as `https://example.okta.com`. A custom authorization server has one such as `https://example.okta.com/oauth2/default`.

**We use the org server, and the id_token has no email. What is missing?**
Id_tokens from the org server can come without `email` and `groups`. Setting `oidc.userinfo_fallback: true` lets the gateway take them from the userinfo endpoint.

**What else does the org server need for groups?**
Two further changes. Request the `groups` scope, and open the Okta app's groups claim filter to the groups you care about. Shown as key paths, the gateway side is:

```text
oidc.issuer: https://example.okta.com
oidc.userinfo_fallback: true
oidc.scopes: [openid, profile, email, offline_access, groups]
```

**And with a custom server?**
Configure that server itself to place `email` in the id_token, along with `groups` if you use them.

**What is `offline_access` doing in the scope list?**
It is the scope through which the gateway obtains a refresh token, and the gateway asks for it by default. Refresh tokens let a developer's session be renewed in the background. Where an identity provider insists on explicit consent for offline access, the OAuth client has to be configured to allow it.

**How soon does a disabled user lose access?**
After the provider disables the user and declines the next refresh, the session is over within `ttl_hours`.